**Q: Deal Desk's tessaro.md: locked-in management is enough to lean PURSUE at a high multiple, right?**

Not by itself. This sample memory entry, from the Claude Managed Agents Deal Desk workshop in anthropics/cwc-workshops, requires two conditions together. Its lesson reads: "when management retention is contractually locked AND channel overlap is provable in diligence, lean PURSUE even at top-of-range multiple." With only one condition met, the lesson does not apply.

It comes from a fictitious closed deal, the 2024 acquisition of Tessaro Controls at a valuation multiple of 8.9x EV/EBITDA. According to the record, the founder stayed 18 months, the channel overlap with the platform was real, and cross-sell hit 140% of plan in the first year.